"Ownership follows the systems" is the first multi-team rule in Anthropic's "A guide to the anatomy of effective commerce agents" (September 2, 2026). Every skill and tool of the agent has a single owner team. In the guide's example, pricing owns the promotion tools and the pricing skill, while care owns the order and returns tools and the customer-care skill. The shared prompt has a single platform-level owner for its common parts and a domain owner for the domain-specific section.